**How do I print Claude's answer as it's being written and still have the whole thing at the end? Python, please.**

Open a stream with `messages.stream` from the Anthropic Python SDK in a `with` block, loop over `stream.text_stream`, and append every piece to a string. This is the pattern in the Claude Cookbook notebook "Low latency voice assistant with ElevenLabs", which runs `claude-haiku-5-5` at low effort:

```python
claude_full_response = ""
with anthropic_client.messages.stream(
    model="claude-haiku-5-5",
    max_tokens=1000,
    output_config={"effort": "low"},
    messages=[{"role": "user", "content": "Hello, Claude."}],
) as stream:
    for text in stream.text_stream:
        claude_full_response += text
        print(text, end="", flush=True)
```

Each `text` value is a fragment of the reply, shown as soon as it arrives. Once the loop finishes, `claude_full_response` contains the complete answer. `anthropic_client` is an `anthropic.Anthropic` instance.